An IT administrator has been asked to approve a connection between Claude and the company's Port software catalog. Before he agrees, he wants a complete inventory of what the connection exposes, by exact name, for his review notes.

The Claude marketplace page for the Port IO plugin gives that inventory. It lists 12 tools:

```
list_blueprints
list_entities
list_scorecards
list_actions
run_action
search_port_knowledge_sources
load_skill
upsert_blueprint
upsert_entity
upsert_scorecard
upsert_action
list_integrations
```

Sorted by prefix, five names begin with `list_` and four begin with `upsert_`. The other three are `run_action`, `search_port_knowledge_sources` and `load_skill`. He can copy these twelve names into his notes as the tool set of Port IO, the plugin that connects Port's context lake and software catalog directly to Claude.